**Who does what with agentic coding tools: a comparison by role**

Agentic coding tools are AI systems that work as autonomous coding agents. Anthropic's guide on scaling agentic coding across an organization describes how several different roles can use them, and the activity differs from one role to the next.

| Role | What Anthropic's guide says they can do |
|---|---|
| New engineers | They can explore and understand complex codebases by asking questions. |
| Site Reliability and DevOps teams | They can build custom agents for on-call incidents. |
| Product managers | They can write requirements informed by actual codebase constraints. |
| Designers | They can turn Figma mockups into functional prototypes. |

For new engineers, the benefit is faster onboarding. The guide lists three subjects that a newcomer can simply ask about: architecture, dependencies, and implementation details.

Site Reliability and DevOps teams take a different position, because they build agents of their own. According to Anthropic, those custom agents automatically triage on-call incidents and resolve them, a use that the guide labels automating incident response.

Product managers and designers are grouped together as non-technical contributors. Each produces something different. The product manager ends up with requirements that reflect the real constraints of the codebase, while the designer starts from a mockup in Figma and ends up with a prototype that functions.